**Worked Example: Listing and Setting Languages for Zoom Live Transcription**

The Windows Video SDK transcription example in the partner-built Zoom plugin (Anthropic's knowledge-work-plugins repository) counts multiple language support and optional translation among the features of live transcription, alongside automatic speech recognition and speaker identification. This walkthrough shows how its C++ code handles languages. A language is represented by an `ILiveTranscriptionLanguage*`, and `m_helper` is the SDK's live transcription helper.

First, the code collects the spoken languages. The helper's `getAvailableSpokenLanguages()` returns a pointer to an SDK vector type, which is walked with `GetCount()` and `GetItem(i)`:

```cpp
std::vector<ILiveTranscriptionLanguage*> languages;
IVideoSDKVector<ILiveTranscriptionLanguage*>* langList =
    m_helper->getAvailableSpokenLanguages();
if (langList) {
    for (int i = 0; i < langList->GetCount(); i++) {
        languages.push_back(langList->GetItem(i));
    }
}
```

Next, a language object is passed to the helper, and its name is printed with `getLTTLanguageName()`:

```cpp
ZoomVideoSDKErrors err = m_helper->setSpokenLanguage(language);
if (err == ZoomVideoSDKErrors_Success) {
    std::wcout << L"Spoken language set to: "
               << language->getLTTLanguageName() << std::endl;
}
```

Translation uses the same pattern through `setTranslationLanguage(language)`. In both cases the example returns false if the helper or the language pointer is null.

Two handlers in the example's `TranscriptionManager` class also concern languages. `OnOriginalLanguageReceived` takes the message in its original language, before translation, and prints it with an `[Original]` prefix. `OnError` receives two `ILiveTranscriptionLanguage*` arguments, one for the spoken language and one for the transcript language, and logs the name of each one that is not null.